**`<tenant>` and `<agent-id>` at the end of `sub`**

In agent tokens issued after a self-hosted Claude Managed Agents upgrade from 0.17.0 or earlier, `sub` ends with this pattern:

```
/issuers/<tenant>/agent/<agent-id>
```

The `<tenant>` part is normally `default`. Services that verify agent tokens should prefer matching on `agent_id`, because a deny rule on the old `sub` format silently stops applying. Where a rule has to use `sub`, make it match both the value it matches today and the new format.